**Limits of a local `ant beta:worker poll` worker**

A local `ant beta:worker poll` worker serves experiments on a self-hosted Claude Managed Agents server and should be used for nothing else. It holds the environment key, and it runs the tools of every session in one process. It also doesn't clone a session's repositories. A session that has repositories still runs, but without them, and the client receives no error about it.